Security Center is a feature of Claude Enterprise that shows an organization where its security settings stand on one page. Anthropic announced in the Claude changelog that the feature had become generally available for Enterprise accounts. The page presents the settings as security controls, each with its current value, and it is reached on the web through Organization settings > Security posture.